**Note to a new teammate: before you sample logs for a Claude eval**

You will probably reach for production logs first when you need inputs for evaluating a Claude app, and that instinct is sound. Transcripts and logs have the highest fidelity of any input source. Below them come bug reports and support tickets, then hand-written examples, and at the bottom inputs synthesized from the codebase. Go down that list and stop at the first source that is available and that the app's owner is comfortable with.

Access alone does not settle it, though. Put two questions to the owner before you pull anything. Will a retention policy force this data to be deleted? Does it hold personally identifiable information (PII) that cannot sit in a repo? The concern is repeatability: if the data has to be thrown away, the eval cannot be run again next quarter, and a synthetic eval that can be re-run is the better asset.

A yes to either question leaves you three ways to proceed:

| Option | Who acts | What ends up in the repo |
|---|---|---|
| Fetch by identifier | The eval runner retrieves the real inputs at eval time | Identifiers only; nothing sensitive lands on disk |
| Anonymized sample | The owner pulls the sample and anonymizes it | The anonymized inputs |
| Synthetic rewrite | You rewrite each real input | Inputs with the original shape and difficulty, identifying content replaced |

With the third option, show the rewrites to the owner before you use them. Two answers of no mean that the logs are usable in practice, and you can ask for the sample.